A cinema's booking assistant needs Claude to check seats. The Java developer would prefer to describe that function as an ordinary class instead of writing JSON by hand. A first attempt, nested inside the service class without a modifier, can't be instantiated when Claude's arguments are parsed.

The Anthropic Java SDK can derive a tool, a function that Claude may ask to call, from an arbitrary Java class. The class name in snake case becomes the tool name, and the fields define the parameters:

```java
@JsonClassDescription("Check free seats for a screening")
static class CheckSeats {

    @JsonPropertyDescription("The film title")
    public String film;
}
```

This class yields a tool named `check_seats` with a `film` parameter, added through `MessageCreateParams.Builder.addTool(Class<T>)`.

Tool classes must be top-level or `static` nested classes. The SDK deserializes tool inputs with Jackson Databind (`com.fasterxml.jackson.databind`), which cannot instantiate non-static inner classes, so adding `static` fixes the first attempt.